# How to prepare a checkout of anthropic-sdk-ruby for development

These steps follow the CONTRIBUTING.md of anthropics/anthropic-sdk-ruby, the GitHub repository of the Anthropic SDK for Ruby.

**1. Install the right Ruby.** The repository holds a `.ruby-version` file that names the version to install. It should work with either of two version managers: rbenv, or asdf together with the asdf ruby plugin. Follow the instructions of whichever manager you prefer.

**2. Install dependencies.** One script fetches everything that is required:

```bash
$ ./scripts/bootstrap
```

**3. See which commands exist.** Running `rake` with no task name shows every runnable command:

```bash
$ bundle exec rake
```

**4. Run the tests.** Most tests need a mock server set up against the OpenAPI spec. The guide points to steady (github.com/dgellow/steady) for this. Start the mock server, then run the suite:

```sh
$ ./scripts/mock
```

```bash
$ bundle exec rake test
```

**5. Set up editor tooling.** The contributing guide describes Ruby LSP as having quite good support for go to definition but not for auto-completion. Solargraph is the reverse, with quite good auto-completion but not go to definition. Each can be installed alongside the other, so there is no need to choose just one.

**6. Know the licensing terms before you submit.** By contributing to the repository, you agree that your contributions are licensed under the Apache License, Version 2.0, whose text is in the `LICENSE` file.